Oskar is designing a database table for Claude Security events, and one column should say how the person making a change had access to the project. His first draft makes the column mandatory and allows only "owner" and "member", which would reject valid rows.

In the Claude Compliance API activity feed (`GET /v1/compliance/activities`), that information is the `access_via` field. It has six possible values: "member", "organization_admin", "organization_capability", "organization_share", "owner" and "unspecified". The field is optional and nullable, so the column must allow missing values.

That definition holds for the four activities about a scan project's knowledge documents and for the two about adding and removing its repositories:

- `claude_security_knowledge_document_created`
- `claude_security_knowledge_document_updated`
- `claude_security_knowledge_document_deleted`
- `claude_security_knowledge_document_version_restored`
- `claude_security_scan_project_asset_added`
- `claude_security_scan_project_asset_removed`